Sources that nobody gathered, and evidence that was gathered but never connected: these are the two failures, called coverage gaps and synthesis gaps, that one skill in Anthropic's claude-for-legal repository names for internal investigations. Its answer has three parts. It records which material has and has not been collected, it works through document dumps so the important items surface without burying the attorney, and it keeps a structured log convertible into a privileged memo at any point. This is the internal-investigation skill of the employment-legal plugin.